**Per-product fields in a List User Activity row**

A `BetaAnalyticsUserActivity` row, returned by the Claude API's beta List User Activity endpoint (`GET /v1/organizations/analytics/users`), splits a user's activity by product:

- `chat_metrics`: Claude.ai
- `claude_code_metrics`: Claude Code
- `cowork_metrics`: Cowork
- `design_metrics`: Claude Design
- `office_metrics`: Office Agent
- `science_metrics`: Claude Science

Alongside these objects, each row carries `web_search_count`, which is the number of web searches performed. The endpoint serves organizations on a Claude Enterprise plan and needs an API key with the `read:analytics` scope.